A fallback credit token (Claude Messages API, beta `fallback-credit-2026-07-01`) reprices exactly one portion of a retry: whatever the first model read from its prompt cache. Caches are kept per model, so a second model has to write the conversation into its own, and a write is more expensive than a read. Sending the token makes that portion bill at the read price instead. The refused request is still charged normally, and so are all other tokens in the retry.